Claude Code can react to a disallowed advisor model by quitting at launch with an error or by running the session with no advisor. The exit happens when the model was passed with the `--advisor` flag, unless the session is a background session, which launches anyway and omits the advisor. When the model came from the `advisorModel` setting, the advisor is turned off for that session. In each case the cause is that the administrator's `availableModels` allowlist excludes the model.